Governance is what allows the Epilepsy Foundation to keep widening the work AI touches even though it involves sensitive health information, David-Alexandre Jost told Anthropic. He said the Foundation itself determines which personal or health information is shared, the way it is stored, and whether developers or researchers get access to it. Those controls are part of an environment able to comply with HIPAA and other requirements, which Jost traced to the Foundation's original decision to build on AWS.